**ID field names of `user.tool_confirmation` and `user.custom_tool_result`**

`user.tool_confirmation` and `user.custom_tool_result` are the two events with which a client replies to tool calls in Claude Managed Agents (beta, `managed-agents-2026-04-01`), and they name their ID field differently. The confirmation, which allows or denies a paused call, has `tool_use_id`. The result, which returns a custom tool's output, has `custom_tool_use_id`. Either field holds an event ID starting with `sevt_`.

```json
{"type": "user.tool_confirmation", "tool_use_id": "sevt_abc123", "result": "deny"}
```

```json
{"type": "user.custom_tool_result", "custom_tool_use_id": "sevt_abc123", "content": [{"type": "text", "text": "No linting errors found."}]}
```